The head of legal at an apparel brand worries that a junior lawyer might send a threatening letter without getting sign-off from the right person. She asks whether the drafting tool will remind the team who must approve.

The cease-desist skill in the ip-legal plugin of Anthropic's anthropics/claude-for-legal repository tells Claude to respect the approval matrix stored in the practice profile. Claude pulls the approver listed in the cease-and-desist (C&D) row under `## Enforcement posture → Approval matrix`. It also pulls any automatic escalations. Both are to appear clearly in the pre-delivery gate, the checkpoint that runs in send mode before any final draft is written to disk. The skill's wording is: "Surface both in the gate; do not smother them."

The profile lives at `~/.claude/plugins/config/claude-for-legal/ip-legal/CLAUDE.md`.